**Is there a setting I can flip to move a live Claude Enterprise MCP tunnel to another certificate option?**

The change is made with a new install. To move a running install to a different certificate option, you do a second install of the tunnel stack, and it replaces the first.

That covers a change among the three options: setup token, your own certificate authority (CA), and your own server certificate. A team that started with a setup token and later wants the CA key in its own certificate system would set up the second install with its own server certificate. For that option, the team creates the CA, an Owner or Primary Owner adds it in claude.ai, and the team issues and renews the server certificate.